Enterprise Frontier Safeguards (EFS) for platforms on Claude models on Google Cloud (Google managed) is in beta and has limits on what traffic it covers. Batch prediction isn't covered. Regional endpoints are a separate case: a platform that wants to use one asks its Anthropic account team first. The standard EFS regions, which are groups of endpoints, are `us` for US multi-region, `eu` for EU multi-region, and `global` for Global.